Two paramedics on the same ambulance crew are studying for a recertification exam during quiet stretches of their shifts. Neither carries a laptop to work. Priya has an iPhone, and Tom has an Android phone. Priya has used Claude at home to quiz herself, and both wonder whether they can do the same from the station with only what is in their pockets.

They can, because Claude has an interface for each of their mobile platforms. Claude for iOS is the one that matches Priya's iPhone, while Claude for Android is the one that matches Tom's phone. Each of them picks the app named for the operating system on their device.

These two mobile apps belong to a set of five ways to access Claude. The remaining three are Chat at claude.ai, Claude Desktop, and the Claude Console / API.